**Vault contents in Claude Managed Agents: three kinds of secret**

A Managed Agents vault accepts three kinds of credential. Two of them are MCP credentials: OAuth credentials, which come with auto-refresh, and static bearer tokens. The third is the `environment_variable` credential, which is substituted into outbound requests at egress. All three are stored as individual credentials under `/v1/vaults/{vault_id}/credentials`, are managed by Anthropic on the developer's behalf, and reach a session when the vault is listed in `vault_ids`. Claude Managed Agents is a beta feature.